Because the advice arrives as an encrypted string, the developer of a firmware-porting agent cannot read it to see whether it ended early. A programmatic signal is needed.

The Claude API advisor tool (`advisor_20260301`, beta), through which an executor model consults an advisor model, provides one. When the advisor hits its cap, the content of the `advisor_tool_result` block includes `stop_reason: "max_tokens"`. This holds for both result variants, plaintext `advisor_result` and `advisor_redacted_result`, whichever advisor model is used.

```json
{
  "type": "advisor_tool_result",
  "tool_use_id": "srvtoolu_abc123",
  "content": {
    "type": "advisor_redacted_result",
    "encrypted_content": "EqQBCkYIBRgCIiQ3YTAwMjY1Mi1mZjM5LTQ1NGUtODgxNC1kNjNjNTk1ZWI3Y...",
    "stop_reason": "max_tokens"
  }
}
```

Check that field to spot truncated advice, then decide whether to raise the cap or let the executor continue with partial guidance. The signal shows up only when `max_tokens` is set on the advisor tool definition.